An engineering lead at a small software company runs an assistant whose sessions last for dozens of turns, and she wants to know whether Anthropic has added any way to adjust a conversation after it has started. Anthropic's Claude changelog answered that on September 1, 2026, when it announced three API betas that give long conversations more control. The first is per-message effort, which changes effort for later turns while preserving the prompt cache. The second is turn-scoped system messages, which render for the current turn only and then stay in history at no token cost. The third is progress notes from thinking, the short notes Claude writes between tool calls, which give users something to read while an agent works. All three were announced as betas, and each one has its own header.